Thinking blocks produced by Claude Sonnet 5.5 are tied to the model and the conversation. They are also bound to an account: they work only in the account that produced them or in an account linked to it. If any other account sends one, the API drops the block before the model sees it, and the request still succeeds. Blocks that earlier models produced are not affected by this account rule.